**`Two Claude Code config files exist` on a shared home directory**

This Claude Code message, shown when both `~/.claude/.config.json` and `~/.claude.json` are present, includes a version requirement for home directories that several hosts share. Before you move either file, update Claude Code on every host to the version the message names or later. In the example wording that version is 2.1.319: `first get every host to version 2.1.319 or later, since an older one can write a moved .config.json back`.